A developer writing the error handler for a trivia-game generator wants one branch that says "forget the discount, just resend". The game retries refused requests on another Claude model using fallback credit, the Claude Platform beta (`fallback-credit-2026-07-01`) whose token avoids paying twice to cache a conversation. Which failures belong in that branch?

These three 400 `invalid_request_error` messages can all be fixed by retrying without the token:

```text
fallback_credit_token: has already been redeemed; retry without it
fallback_credit_token: cannot be redeemed from a sandbox with restricted network access; retry without it
fallback_credit_token: invalid or malformed
```

The third has an alternative. It means the token was changed or cut off, so if the handler still has the original value, it can send the token exactly as received. Keep the 529 `redemption temporarily unavailable` error out of this branch, because that one calls for resending with the same token.